Coverage, more than time saved, was the real change that one user at Harvey reported from working with Anthropic's proactive agent. "I can follow far more of the business than one person could and still know what's moving," he said. The speaker was Curtis Salinas, Harvey's Head of Business Technology, who likened the agent to a chief of staff who never clocks out. He was describing Claude Duet, and Anthropic published his comments in December 2026.